A museum's collection database reaches Claude through a Claude Platform MCP tunnel (research preview), installed from the Anthropic Helm chart without programmatic access. The 90-day server certificate is nearly expired, and nothing has replaced it.

This mode has no cert-renew CronJob, so renewal is manual. From the `mcp-tunnel/` directory kept after install, the developer signs a fresh certificate with the existing certificate authority (CA), which must not be regenerated, and updates the Secret:

```bash
export TUNNEL_DOMAIN=YOUR_TUNNEL_DOMAIN_HERE
openssl req -new -key data/tls.key -out /tmp/server.csr \
  -subj "/CN=${TUNNEL_DOMAIN}"
openssl x509 -req -in /tmp/server.csr \
  -CA data/ca.crt -CAkey data/ca.key -CAcreateserial \
  -out data/tls.crt -days 90 -extfile data/tls.ext

kubectl -n mcp-tunnel create secret generic mcp-tunnel-cert \
  --from-file=tls.crt=data/tls.crt --from-file=tls.key=data/tls.key \
  --dry-run=client -o yaml | kubectl apply -f -
```

The proxy hot-reloads the new certificate from the Secret mount.